**What are some concrete ways to check AI output? "Be careful" isn't much help.**

Three techniques give you something specific to do. Ask the AI for sources, and then check those sources yourself. Run the same question multiple ways and see whether the answers are consistent. For document-based tasks, ask the AI to quote directly from the source material instead of paraphrasing it.

How much of this checking a task deserves depends on what you are asking, the stakes and how verifiable the output is. The checks you perform are also what you describe in an AI diligence statement, the disclosure that explains AI's role in your work and how you verified the result.